**`"onFailure": "block"` for PreToolUse hooks in Claude Code's Code Mode**

`"onFailure": "block"` is the setting that makes a failing hook block the action, and it is available on command, HTTP and MCP tool hooks. It became necessary in Code Mode, where a script makes tool calls, with Claude Code 2.1.329 (November 19, 2026). That release changed Code Mode so that a PreToolUse hook that errors no longer refused a script's tool call, matching what happens outside Code Mode. A hook that must refuse needs this field:

```json
"onFailure": "block"
```